**`agent.message` output in the deploy-and-draft client**

`agent.message` events supply the text printed by the Python client from the async tools tutorial for Claude Managed Agents (beta, header `managed-agents-2026-04-01`). That client asks a `claude-opus-5-6` agent to deploy, then requests a release note while the `deploy` custom tool runs in the background. It prints each text block that it receives:

```python
case "agent.message":
    for block in event.content:
        if block.type == "text":
            print(block.text)
```

The messages usually contain the draft note and the deploy's outcome. Both their phrasing and their sequence change between runs.